Permissions, in the menu at the top of a widget's page in Claude for Android, has the switch for taking back a Claude-made home screen widget's access to Claude or a connected app. If the widget uses a connected app (a connector) or a scheduled task's data, turning that switch off erases the data entered into it, so the Claude app asks first. The widget then pauses until you tap "Allow" again. Such widgets are in beta on Pro, Max, and Ultra.